An administrator who wants to script onboarding and offboarding in a Claude Enterprise (claude.ai) organization needs calls that invite people, withdraw invitations, find members by email, adjust roles, and remove accounts. The script may also need to maintain groups and group membership, inspect custom roles, or end a member's sessions everywhere while keeping them in the organization (a beta capability). All of these tasks belong to the user management part of the Claude Admin API.